**Can an `org:admin` token manage every federation rule in my organization?**

*I'm scripting our Workload Identity Federation setup and assumed admin scope means no limits.*

It has limits. A federation rule with `oauth_scope` set to `org:admin` gives the minted token full Admin API access, covering things like organization members, invites, workspaces, and API keys, apart from a few requests.

Two restrictions affect your script. First, an `org:admin` access token can create or modify only rules whose scope is `workspace:developer` or `workspace:inference`. Second, it cannot update an issuer that backs a rule with any other scope. A rule scoped to `workspace:manage_tunnels`, for example, is out of its reach, and so are updates to the issuer behind that rule.